**Claude Tag in a one-to-one DM**

A one-to-one DM with Claude Tag is a conversation between a single person and Claude, and Claude always replies there without an @-mention. Every message in such a DM is already addressed to Claude, so adding `@Claude` is unnecessary. This differs from a channel or a group DM, where an untagged top-level message gets a reply only sometimes.